**What the body of an MCP tool should do**

A Model Context Protocol (MCP) tool built on a modern SDK should send back structured data alongside its text content. Where pagination applies, the tool should support it. When something fails, the error needs proper handling and a message that is actionable, meaning it points the agent toward a solution. Input and output work belongs in async/await code. These four implementation points come from Phase 2 of mcp-builder, Anthropic's skill in the anthropics/skills repository on GitHub.